After a long afternoon reviewing test outputs for a lesson-planning skill, a teacher asks Claude whether the small local web page that displayed the results is still running in the background, and who is supposed to stop it.

That job falls to Claude. The skill-creator skill, published in Anthropic's claude-plugins-official repository, shows results through an eval viewer: a server started by `eval-viewer/generate_review.py` as a background process, with its process ID saved by `VIEWER_PID=$!`. When Claude is done with the viewer, the skill tells it to shut the server down with this command:

```bash
kill $VIEWER_PID 2>/dev/null
```

The command stops the process whose ID was recorded at launch, and `2>/dev/null` discards any error output. The instruction comes at the step where Claude reads the user's `feedback.json`, after the user has said the review is finished.